Priya runs IT for a small architecture firm and has been asked to point Claude Desktop at the company's own inference provider. She is working from a spreadsheet of settings she pieced together herself, unsure which fields her provider needs or which network destinations must be reachable.

The in-app configuration window is the recommended way to configure Claude Desktop for third-party inference, a setup known as Claude Desktop on 3P. It replaces each part of her guesswork. The window validates values as she enters them, shows exactly which fields her inference provider requires, and computes the network egress allowlist for her settings, meaning the outbound destinations to allow. To reach it, she chooses **Help → Troubleshooting → Enable Developer Mode** and then **Developer → Configure Third-Party Inference…**.